**Troubleshooting: AI seems to be doing the learning for you**

**Symptom.** You use AI for coursework and finish assignments, but you are unsure whether you are learning or whether the work still represents you.

**Target state.** The AI Fluency for Students course on Claude Academy teaches an approach to AI-augmented learning in which AI enhances your talent, effort and education and does not replace them. The course sets a related standard for career thinking and job seeking, where AI use should maintain authenticity.

**Check 1: Reflect on your practice.** The course offers three questions:

- "Is this helping me grow?"
- "Am I developing needed skills?"
- "Am I being honest about AI's role?"

It stresses that this reflection should be continuous, because regular review of how you use AI supports continued growth and keeps your practice aligned with your values.

**Check 2: Confirm that you are still the human in the loop.** In the course, that phrase describes a person who decides what to ask, evaluates whether AI outputs make sense, and brings their values to every interaction. Look at a recent AI session and test it against each of the three. For example, pasting an answer into your notes unread skips the evaluation.

**Check 3: Compare your habits with your policy.** The course leaves you with a personal AI policy that reflects your individual values, so read it against what you actually did.

**Expect to repeat these checks.** The course describes AI Fluency as a journey of continuous learning and ethical development.